A birdwatching app turns members' field notes into tidy sighting records. Its developer copies two names, `claude-sonnet-4-6` and `claude-haiku-4-5-20251001`, from the Claude API setup into a deployment on Claude Models on Google Cloud (Google managed) and wants to know whether both can stay as they are.

The first can. For the Claude 4.6 generation and later, the Google managed offering uses the same ID format as the Claude API.

The second needs one character changed. For models before the 4.6 generation, the Google managed format sets off the snapshot date with `@` where the Claude API has a hyphen:

```text
claude-{name}-{major}-{minor}@{YYYYMMDD}
```

Claude Haiku 4.5 is therefore written `claude-haiku-4-5@20251001` there. The `@` form does not apply to Claude Models on Google Cloud (Anthropic managed), whose format matches the Claude API for these earlier models too.